**Three cases for an HTTP helper that talks to Managed Agents**

A helper function that builds raw requests for a Claude Managed Agents (beta) application has three cases to tell apart. Requests to the Files API or the Skills API need no beta opt-in, since those APIs have left beta. Requests to memory stores need `agent-memory-2026-07-22` and fail with a 400 if the Managed Agents value comes along too. Requests for agents, environments, sessions, vaults, deployments or deployment runs need `managed-agents-2026-04-01`. The header that carries the value in the last two cases is `anthropic-beta`.